**Q: Is there a quick way to glance at a running Claude Code workflow without typing a command? I thought `/workflows` was the only option.**

There's a second place to look. While a dynamic workflow (a script that runs many subagents in the background) is going, Claude Code shows a one-line progress summary in the task panel below the input box.

To see more than that line, press the down arrow to focus the summary, then press Enter to expand it.

The `/workflows` command remains the other route. It opens the run's progress view, or a list of runs where you select one and press Enter, and shows each phase with its agent count.